Consecutive same-role messages are permitted in the Claude Messages API. When two or more neighboring entries in `messages` share a role, the API combines them into a single turn, so strict alternation between `user` and `assistant` is not required. In this TypeScript SDK example, both entries are treated as one user turn:

```typescript
const messages: Anthropic.MessageParam[] = [
  { role: "user", content: "My name is Alice." },
  { role: "user", content: "What's my name?" },
];
```